**Why a message between Claude Code agents may never arrive**

A message from one Claude Code agent to another, for example between teammates in an experimental agent team, can be stopped before it reaches the recipient. Even a structured protocol message like a shutdown request is inspected ahead of delivery, and a blocked one goes undelivered. Not every message passes through this inspection, which means you should find out which ones skip it before depending on it. The inspection is the auto mode classifier's review of `SendMessage` messages.